**Advice column: "My Claude Opus 5.6 coding agent works in silence"**

*Our web app runs a coding agent on Claude Opus 5.6 through the Claude API. Users submit a task and watch tool calls scroll past with no explanation. How do we get the agent to talk, and how do we display what it says?*

Your question has a prompt half and a rendering half.

In agentic coding, Claude Opus 5.6 can begin calling tools before it has told the user its plan. Adding this text to your system prompt addresses that:

```text
Before you start, tell the user in a sentence or two what you plan to do. While you work, give the user a short update alongside your next tool call whenever you start a major new part of the work, change your plan, or launch something slow.
```

In Anthropic's testing, the model then shared its plan first reliably. Output tokens rose by about 10 percent, so allow for that in your budget.

Rendering is where updates get lost. The plan and most short updates come back as `text` blocks. Anything longer than a sentence or two arrives as a progress-update `thinking` block, and those blocks are empty by default. An interface that draws only `text` blocks will drop the longer updates.

To show both kinds, send this setting with the `thinking-display-updates-2026-08-18` beta:

```json
"thinking": {"type": "adaptive", "display": "updates"}
```

Then have your interface display every `text` block, plus each `thinking` block that has text in it.